**Q: I like writing tests and want to help with MCP Inspector V2. Does each interface have its own separate test setup?**

The plan is for shared testing across all of them. The testing apparatus for Model Context Protocol (MCP) Inspector V2 consists of shared test harnesses, fixtures and integration tests that cover every Inspector surface: Inspector Core (the shared-code architecture), the Web UI, the CLI and the TUI (terminal UI). Keep the timing in mind, though. The Inspector V2 Working Group charter adopted on 2026-04-11 gave this work item the status Planning, with the group's WG Leads as owners, so it was not yet marked In Progress on that date.